"Connection's OAuth tokens" is the Claude Platform OAuth (beta) term for two tokens tied to a connection, the record of a link to your app whose ID starts with `ocon_`. The first is the access token that `auth.claude.com` returns for the connection. The second is the refresh token, which `auth.claude.com` returns with `offline_access`.